Daily inventory reports never show up in the Amazon S3 bucket that a marina booking service built with its own scripts, even though the Claude Console's test went green. The developer had taken the pass as a full audit.

The bucket is customer-owned storage for Enterprise Frontier Safeguards (EFS, in beta), which keeps a workspace's Sealed Safety Data in the company's own cloud account. **Test setup** inspects only parts of a self-built setup, and three areas need a manual comparison with the CloudFormation template:

- The S3 Inventory configurations, which the test skips.
- The KMS key's policy and settings, rotation among them. The test confirms only that Anthropic can use the key through Amazon S3.
- Most of the bucket policy. Just two statements get checked, the ones that refuse other setups' roles.

He opens the template beside his scripts and starts with the inventory configurations.